`ENABLE_CLAUDEAI_MCP_SERVERS` is an environment variable read by Claude Code. Giving it the value `false` turns off the claude.ai connectors, which are MCP servers from claude.ai, that Claude Code fetches itself. The result matches the `disableClaudeAiConnectors` setting, except that it lasts only for the current shell session:

```bash
ENABLE_CLAUDEAI_MCP_SERVERS=false claude
```